The Verification Portal (https://portal.anthropic.com) should not be opened from an internal organization, the one where staff use Claude, until that organization is linked for Enterprise Frontier Safeguards (EFS, in beta). Two more actions wait until the link exists: accepting terms with that organization, and requesting zero data retention (ZDR) for it. Each of the three can block the link to the organization that carries customers' traffic.